A trainee at a research firm has moved his earnings forecast by about 2% and wonders whether that is enough to publish a different expected share price. The earnings-analysis skill, part of the earnings-reviewer plugin in Anthropic's financial-services repository, offers a rule of thumb for the price target decision in Step 10 of its workflow, with 5% as the dividing line.

If estimates changed significantly, by more than 5%, the price target usually changes. If they changed marginally, by less than 5%, the target may be maintained. A third case stands apart from the numbers: if the investment thesis strengthened or weakened, the target may change even without any estimate change.

At 2%, the trainee may keep the existing target, though he should still ask whether the quarter made the thesis stronger or weaker. The wording is "usually" and "may", so the threshold guides judgment without fixing the outcome.